# Worked example: outputting geos and an External Storage ID

An engineer uses the Anthropic Terraform provider (`anthropics/anthropic`, public beta) and wants three facts about an existing Workspace: its data residency configuration, whether all inference geos are allowed, and which External Storage receives its retained safeguards data. This Workspace's `safeguards_storage` is `external`. The `anthropic_beta_workspace` data source supplies all three.

```hcl
variable "workspace_id" {
  type = string
}

data "anthropic_beta_workspace" "ws" {
  workspace_id = var.workspace_id
  betas        = ["efs-2026-10-01"]
}

output "residency" {
  value = data.anthropic_beta_workspace.ws.data_residency
}

output "all_geos_allowed" {
  value = contains(data.anthropic_beta_workspace.ws.data_residency.allowed_inference_geos, "unrestricted")
}

output "storage_id" {
  value = data.anthropic_beta_workspace.ws.inference_data_privacy.safeguards_storage.external.external_storage_id
}
```

The first output returns the read-only `data_residency` block, which has a list of strings, `allowed_inference_geos`, and two strings, `default_inference_geo` and `workspace_geo`.

The second output searches a list instead of comparing strings. `allowed_inference_geos` lists the permitted inference geo values, and the API's "unrestricted" value, which allows all geos, arrives in Terraform as `["unrestricted"]`.

The third output depends on the `betas` line. Without `efs-2026-10-01` in `betas`, Terraform doesn't read `inference_data_privacy`, the read-only attribute that nests `human_review`, `safeguards_storage` and `transcripts_storage`.

The value of `storage_id` is an External Storage ID, which begins with `estrg_`. One case differs: through Claude Platform on AWS, storage whose `provider_config.type` is `aws` is identified by its bucket ARN, in the form `arn:<partition>:s3:::<bucket_name>`, with `<partition>` being the partition of the bucket's region. `transcripts_storage.external` holds an `external_storage_id` string that follows the same rules.